**Q: Zoom REST API preflight runbook: what does it check, and in what order?**

The "REST API 5-Minute Preflight Runbook", part of the partner-built Zoom plugin in Anthropic's knowledge-work-plugins repository, runs six checks in this order:

1. Auth flow and endpoint
2. Scope and account context
3. ID semantics (Meeting ID versus Meeting UUID)
4. Pagination and rate limits
5. Webhook-driven workflows
6. Quick probes, such as `GET /v2/users/me`

Two reference parts follow the checks. One is a fast decision tree that maps 401 errors, 404-like behavior and 429 spikes to likely causes. The other is a list of common integration mixups, such as treating a REST `join_url` as a Meeting SDK join payload.